Mei builds an internal helpdesk tool and pastes ticket text directly after her instructions, leaving no marker for where the definitions stop and the customer's words begin. The Python prompt template in the Claude Cookbook guide "Classification with Claude" separates those parts with XML tags so Claude can parse them easily. Definitions go inside `<categories>`, the message goes inside `<ticket>`, and the last line states the answer format. Python's `.replace()` fills the two double-brace placeholders.

```python
prompt = (
    textwrap.dedent("""
    You will classify a customer support ticket into one of the following categories:
    <categories>
    {{categories}}
    </categories>
    Here is the customer support ticket:
    <ticket>
    {{ticket}}
    </ticket>
    Respond with just the label of the category between category tags.
    """)
    .replace("{{categories}}", categories)
    .replace("{{ticket}}", X)
)
```

Here `categories` is the string of XML category definitions and `X` is the ticket text. Mei sends `prompt` as the user message.